**Q: My manager wants a rough bill for a job on Claude Mythos 5.2: about 10 million tokens in and 2 million out. Does the restricted model carry a surcharge over Fable?**

There is no surcharge. Claude Mythos 5.2, which is limited to verified organizations, is priced exactly like Claude Fable 5.2, at $8 per million input tokens and $40 per million output tokens.

At those base rates, 10 million input tokens cost $80 and 2 million output tokens cost another $80, for a total of $160. Running the same job through the Batch API takes 50% off both the input and the output, which brings each side to $40 and the whole job to $80.